Restarts, deletes, and config edits alter system state, so an agent working unattended should not run them on a hunch. An error that looks like one usually cured by a restart may have another cause altogether. Claude Fable 5.1 can be told to confirm, before any such command, that the evidence backs that particular action. Anthropic includes this instruction in the autonomy block, its recommended system prompt addition for keeping the model working until a task is finished.